**What still runs under Claude Code's `denyInsteadOfPrompting`**

*Won't `denyInsteadOfPrompting` block basically every tool? How does Claude Code get anything done with it on?*

It only refuses calls that would otherwise have stopped at a permission prompt. With `permissions.denyInsteadOfPrompting` set to `true` (Claude Code v2.1.319 or later), a tool call still proceeds whenever one of these approves it:

- an allow rule,
- the permission mode the session is in,
- the classifier that auto mode uses.

For the remaining calls, the ones that would have prompted, you can approve most of them by answering from a `PermissionRequest` hook. It's "most" and not all, because certain calls are denied before a hook is ever consulted, for example `rm -rf ~` in `auto` mode when no ask rule covers it.